**Q: Any way to see how long my Claude Code login lasts?**

For a claude.ai login, run this in your shell:

```bash
claude auth status --text
```

In Claude Code v2.1.318 or later, the output includes a line that starts with `Sign-in` and gives a range of two dates for when the login ends:

```text
Sign-in ends: between 2026-11-20 and 2026-11-23 (2026-11-23T17:04:11.000Z)
```

Plan to sign in again before the earlier of the two dates. If you don't see the line on a supported version, either you're using a credential other than a claude.ai login or no end date is known. The line is absent in both cases.